`OTEL_LOG_USER_PROMPTS=1` reveals more than the user's prompt when Claude Code runs under detailed beta tracing. In that mode, OpenTelemetry spans also carry the new user messages, tool results and system reminders sent with each request, along with system prompt text and model output. The `claude_code.system_prompt` event carries the complete system prompt as well.